The oss-review skill in the ip-legal plugin of Anthropic's claude-for-legal repository explains its caution about open source licenses by comparing two kinds of door. Under-classifying license risk is, in its words, a "one-way door": a ship decision made on a permissive-by-default assumption "becomes a source-disclosure obligation or an injunction months later." Over-flagging, by contrast, is a "two-way door," because the attorney narrows the list in review.